# Code review: the starting event of a scheduled scan

The pull request adds a Claude Managed Agents scheduled deployment (beta, `managed-agents-2026-04-01`), which creates a session whenever its cron schedule fires. It uses the Python SDK. According to the description, each run writes a findings file and emails it to the team.

```python
deployment = client.beta.deployments.create(
    name="Weekly compliance scan",
    agent=agent.id,
    environment_id=environment.id,
    async_tools={"type": "enabled"},
    initial_events=[
        {
            "type": "user.message",
            "content": [{"type": "text", "text": "Run the weekly compliance scan."}],
        },
    ],
    schedule={
        "type": "cron",
        "expression": "0 20 * * 5",
        "timezone": "America/New_York",
    },
)
```

**Reviewer:** The call is well formed, and a `user.message` is a valid opener. My concern is fit. This run exists to produce one deliverable, the findings file. For that kind of job the default, shared with ordinary sessions, is `user.define_outcome` with a drafted starter rubric. A message suits conversational runs and runs with no checkable output.

**Author:** The run ends by sending email, which acts on an outside system. I thought such runs start with a message.

**Reviewer:** That applies when changing outside records is the work itself, as with filing, escalating or closing tickets. Those runs leave no artifact for the grader to score. A run that builds a report, a dataset or a PR keeps its outcome even when it emails or posts the result afterward. Our file is still there to be scored.

**Author:** Could a `system.message` go in the list too? Session creation doesn't take one.

**Reviewer:** Yes. The `initial_events` of a deployment accepts `system.message`, which differs from a session's `initial_events`.

**Requested change:** replace the message with `user.define_outcome` and a rubric for the findings file.